Some organizations have a policy against consenting to third-party apps, and by default the Claude add-in for Outlook relies on Anthropic's multi-tenant app. Such an organization can supply a single-tenant Entra app of its own. The app must hold the delegated permissions offline_access, User.Read, People.Read, Calendars.Read and Mail.ReadWrite, and an admin must have consented to them. Its client ID then goes into the manifest built by the claude-for-msft-365-install plugin, as `graph_client_id=<your-app-guid>`.